**Do two retention levels mean two separate deployments on Claude Platform on AWS?**

*Some of our business customers qualify for zero data retention (ZDR) and some don't. I'm hoping to avoid rebuilding everything twice.*

Workspaces can handle the split. On Claude Platform on AWS, ZDR for your customers ("end customers") applies to a workspace, and the same holds on Claude Platform and on Claude Models on Google Cloud (Anthropic managed). For the models your ZDR terms cover, separate requests into two groups, for example like this:

| Workspace serves | Data retention |
| --- | --- |
| Eligible end customers | ZDR |
| End customers who aren't eligible | Standard |

Amazon Bedrock works differently: there, ZDR applies to a whole AWS account rather than a workspace.